# Worked example: getting the orchestration script Claude wrote

A developer runs a fact-check as a Claude Code dynamic workflow from the Python Agent SDK (0.2.90 or later) and wants to read the plan behind it. That plan is a complete JavaScript script which Claude supplies when it calls the `Workflow` tool and which the runtime executes in the background. It can be obtained in two places.

**At launch, from the tool call.** The `AssistantMessage` contains a `ToolUseBlock` whose name is `Workflow`, and the script text is its `script` input.

**After the run, from disk.** The runtime also persists the script as a file in the session's directory under `~/.claude/projects/`. The tool result, a `ToolResultBlock` within a `UserMessage`, states that path and a task ID in plain text.

```python
script, path, task_id = "", None, None
async for msg in query(prompt=prompt, options=options):
    if isinstance(msg, AssistantMessage):
        for block in msg.content:
            if isinstance(block, ToolUseBlock) and block.name == "Workflow":
                script = block.input.get("script", "")
    elif isinstance(msg, UserMessage) and isinstance(msg.content, list):
        for block in msg.content:
            if isinstance(block, ToolResultBlock):
                text = block.content if isinstance(block.content, str) else str(block.content)
                if m := re.search(r"Script file: (.+?\.js)", text):
                    path = m.group(1)
                if m := re.search(r"Task ID: (\S+)", text):
                    task_id = m.group(1)

if path and Path(path).exists():
    print(Path(path).read_text())
```

The two regexes depend on the wording of the tool result. They are handy for a demo and are not a stable API, which is why the code checks `path` before using it.